A client who recently remarried holds brokerage accounts and several alternative investments. Her advisor suspects that some accounts are still held in the wrong name or list outdated heirs, but the records sit on different platforms. The estate-and-tax-brief skill in Anthropic's Claude for Financial Advisors plugin cross-checks a household's estate plan against two things on those platforms: account titling, meaning how each account's ownership is recorded, and beneficiaries. It looks at the custodian, Schwab, and at portfolio and alternatives platforms, namely Orion Connect, Addepar, CAIS and iCapital. A platform in this group is read only where Claude found its tools. The skill surfaces three kinds of problem as prioritized flags: unfunded trusts, titling mismatches and beneficiary gaps. It reports them to the advisor and never retitles an account or changes a beneficiary.